Setting up three agents for a brewery's keg-tracking service, a developer configured tools carefully on the lead and isn't sure whether the two helpers need the same treatment.

In a Claude Managed Agents (beta) multiagent session, each thread takes its tools from its own agent's config, so every agent gets its own tool entry. In the code-review team pattern, the engineering lead, the concurrency reviewer and the test writer all put `"permission_policy": {"type": "auto"}` inside the `default_config` of their `agent_toolset_20260401` entry. The lead additionally switches off `web_fetch` and `web_search` through `configs`. Its `tools` argument to `client.beta.agents.create` in the Python SDK:

```python
tools=[{"type": "agent_toolset_20260401",
        "default_config": {"permission_policy": {"type": "auto"}},
        "configs": [{"name": n, "enabled": False} for n in ("web_fetch", "web_search")]}],
```

The reviewer's `default_config` is `{"enabled": False, "permission_policy": {"type": "auto"}}`, and the test writer's is `{"enabled": True, "permission_policy": {"type": "auto"}}`.